item, listed in the Claude marketplace for searching, analyzing, and acting on CRM (customer relationship management) data, gives Claude seven tools whose names refer to CRM objects. They are `search_objects`, `get_object`, `list_object_types`, `get_object_schema`, `create_object`, `update_object`, and `delete_object`. Alongside these object tools, item provides one more named `ask_item_assistant`, which appears first in its tool list.